Greta's agent connects to two Model Context Protocol (MCP) servers. One updates its tools about once a day, and the other generates them constantly. She keeps a hand-written table of server names and guessed refresh times, because nothing in the responses tells the two apart.

MCP proposal SEP-2549 (created 2026-04-09) describes this gap: notifications alone carry no freshness signal. A server whose tool list changes once a day looks identical to one whose list changes every second, as both simply send a notification when something changes.

A time-to-live (TTL) supplies an explicit freshness hint. Each server states `ttlMs` in milliseconds on its `tools/list` result, so the stable server could send `86400000` (one day) and the volatile one `0`, meaning immediately stale. Greta's client can read those values in place of her table. Authoritative requirements are in the current MCP specification.